Which number goes in the config? A newsroom's fact-checking agent on Claude Haiku 4.5 can ask a stronger model for direction, and its developer is guessing at the turn on which to remind it.

Measurement replaces the guess. The agent uses the advisor tool (beta, Messages API, header `advisor-tool-2026-03-01`), in which an executor model consults an advisor model. The reminder is the nudge, and `NUDGE_TURN` is the loop constant naming the assistant turn it precedes.

Run representative tasks with no nudge and note, for each, the first turn whose response holds a `server_tool_use` block named `advisor`. If the executor already calls reliably, typically starting at turn N, set `NUDGE_TURN` greater than N. Should the fact-checker usually begin calling at turn 4, for example, a value of 5 or more fits. An earlier reminder can trigger a call before context is gathered and displace the better-timed one.